Reusing a Safety Case poller for Anthropic's Safety Notices takes one main change: the stored timestamp. A notice, Anthropic's message about your cases or organization, is never modified, so `updated_at` and `order_by` don't exist for it. The job instead keeps the highest `created_at` seen and sends it as `created_at[gte]`, together with `order=asc`. Two habits carry over: read every page, and match on `id` because results can repeat. In the Safety Cases API (beta, part of the Compliance API), the endpoint is `GET /v1/compliance/review/notices`.